# Five Beliefs About `ant apply` in CI, Corrected

`ant apply` is the `ant` CLI command (version 1.30.0 or later) that keeps Claude API resources in sync with files and tracks them in the lockfile `claude-lock.json`.

**"A green dry-run check means the change is safe to apply."** A passing check says nothing about that. `ant apply --dry-run` exits 0 whether or not the plan is blocked, so someone has to read the output.

**"A dry run at least refreshes the lockfile."** It doesn't. The plan is printed, no resource is touched and `claude-lock.json` stays unwritten.

**"One command covers the whole pipeline."** The recommended setup uses two, at different moments:

```bash
ant apply --dry-run .   # on pull requests, for reviewers
ant apply --yes .       # on the default branch, after merge
```

A GitHub Actions workflow such as `.github/workflows/ant-apply.yml` that triggers on pushes to `main` and runs the second command handles only the apply. The pull request plan has to be set up in addition.

**"Adding `-v` makes the run more thorough."** `--verbose`, or `-v`, affects only the display: the plan also lists unchanged resources and shows full field values. The complete set of flags is `--dry-run`, `--yes`, `--force`, `--prune`, `--upgrade`, `--lock-file <path>` and `--verbose`.

**"The workflow can do the very first apply."** The first `ant apply` is the one that creates `claude-lock.json`, and a workflow whose last step uses `git diff --quiet claude-lock.json` and `git commit -am` commits changes only to a lockfile that Git tracks already. Run the first apply on your own machine, commit the lockfile, and then turn the workflow on.